**Q: How does the sample user search tool in the mcp-builder Python guide shape its results, including the empty case?**

`example_search_users`, in the complete example of Anthropic's mcp-builder Python guide (anthropics/skills repository), checks for an empty list first and returns "No users found matching '<query>'", whichever format was requested. With results in hand, it branches on the `response_format` input.

Markdown output starts with the heading `# User Search Results: '<query>'`, then a "Found {total} users (showing {n})" line, where n is the number returned. Each user gets a `## name (id)` heading with the email and, when present, the team.

JSON output serializes four keys with two-space indentation:

```python
response = {
    "total": total,
    "count": len(users),
    "offset": params.offset,
    "users": users
}
return json.dumps(response, indent=2)
```